Twenty laptops need preparing for a weekend coding workshop where students will build a haiku bot from the command line. The instructor wants the shortest possible checklist for giving each terminal access to the Claude API.

Anthropic's cURL examples for the Claude API have a single setup step, which is to put the API key in an environment variable named `ANTHROPIC_API_KEY`:

```bash
export ANTHROPIC_API_KEY="your-api-key"
```

Every request then reads that variable into its `x-api-key` header, so the handout's commands are identical for all students and none of them contains the key itself:

```bash
curl https://api.anthropic.com/v1/messages \
  -H "Content-Type: application/json" \
  -H "x-api-key: $ANTHROPIC_API_KEY" \
  -H "anthropic-version: 2026-10-21" \
  -d '{"model":"claude-opus-5-6","max_tokens":16000,"messages":[{"role":"user","content":"Write a haiku"}]}'
```

Each student replaces `your-api-key` in the export line with a real key.